# One bucket, from registration to deletion: an EFS storage timeline

This example follows one customer-owned bucket through its life with Enterprise Frontier Safeguards (EFS), which is in beta. The bucket can be in Amazon S3 or Google Cloud Storage. At every stage, its status appears in the Claude Console on the Data retention page (platform.claude.com/data-controls/retention). Select **Organization** at the top and look under **Storage destinations**.

**Stage 1: not yet tested.** An administrator has added the bucket, but **Test setup** hasn't passed. The label is **Needs setup**.

**Stage 2: tested and unused.** Once **Test setup** passes, and while no workspace uses the bucket, the label is **Ready**.

**Stage 3: in use.** Anthropic checks the bucket before a workspace first uses it. With a workspace set to use the bucket, the label is **Active**, and Anthropic checks it once a day. If the most recent check didn't pass, the Console shows **Failed last check**. A passing daily check has a limit: it can pass while the bucket's IAM roles for Transcripts and Safety Cases fail.

**Stage 4: no longer used.** When no workspace uses the bucket any more, the label becomes **Draining**. The organization still has to keep the bucket, and it has to keep Anthropic's access to it. Daily checks continue in this stage, but a failed check leaves the label at **Draining**.

**Stage 5: being removed.** The label **Deleting** means that Anthropic is finishing a delete of the storage destination. The organization can't use a destination in this state.

**Ready** and **Draining** both describe a bucket with no current workspace. History separates them: a **Draining** bucket was used by a workspace earlier.